An Owner's claude.ai session counts as a complete set of credentials for impersonating a Claude Enterprise MCP tunnel proxy. Owners and Primary Owners can create both the connect token and the setup token, so an attacker holding that session needs nothing more to run a proxy that Anthropic trusts. If an Owner's account could be exposed, follow the tunnel's compromise response. That response also applies when both tokens or a private key could be exposed. The leak response is for cases where a single kind of token could be exposed.